A webhook delivery in Claude Managed Agents is a POST that Anthropic makes to report a session state transition. Four properties define it. The destination is your own HTTPS endpoint, that endpoint is registered in the Console, the request is signed with HMAC, and the payload is thin, holding IDs only. Webhooks are one of three ways to receive session events, next to the SSE stream and the paginated polling endpoint.